**Q: How do I get my code and a few input files in front of a Claude Managed Agents agent?**

Use two kinds of resources. For code, a `github_repository` resource puts the repo on disk. It takes the URL plus an optional `mount_path` and `checkout`, and you supply its token (`authorization_token`) at session setup. The mount is filesystem-only, so opening a pull request also requires the GitHub MCP server.

For seed files, upload each one through the Files API, then mount it with a resource of this shape:

```
{type: "file", file_id, mount_path}
```

Here `file_id` identifies the uploaded file and `mount_path` is where it appears. Files mounted this way are read-only, while the agent can edit files in a repo mount.